Before a customer or engineer installs a community MCP server, they receive an evaluation of its currency, maintainer, requested scope and security review, along with a recommendation and setup instructions. For a vendor's own MCP server, the customer's admin handles credentials and enables the connector, supported by a research finding, a check of the plan tier, a recommended scope and step-by-step instructions, with a test call following the connection. These deliverables come from the custom-connector skill of Claude for Manufacturing, at Tier 2 and Tier 1 of its access ladder respectively.